**`wait` responses may lack Claude's preceding text**

A response that calls `wait` has a `stop_reason` of `tool_use` and a `tool_use` block named `wait`, the tool Claude uses with async tools on the Claude Messages API when it has nothing else to do until a result arrives. What Claude writes before that call is less dependable. It doesn't always reach the application as a `text` block, so code that handles these responses shouldn't require one.